How far back should a crossword-construction assistant slice its message list if the setter wants the last two clue discussions untouched? The list alternates between questions and replies, and the Python developer keeps miscounting.

With keep-tail compaction on the Claude API (beta), the app picks the boundary between summarized and verbatim messages. Counting a turn as one `user` message and one assistant reply, the index is twice the number of turns, taken from the end:

```python
KEEP_TURNS = 2
split = -2 * KEEP_TURNS
older, recent = history[:split], history[split:]
summary = client.beta.messages.create(
    model="claude-opus-5-6",
    max_tokens=16000,
    system=SYSTEM,
    betas=["compact-2026-09-04"],
    messages=older,
    compaction={"type": "summarize"},
)
```

Run right after a reply is appended, this cuts four messages from the end, so `recent` opens with a `user` message. Only `older` is passed as `messages`. If the assistant uses tools, the cut must also keep every tool call beside its result.